**Cheat sheet request: session file listing across SDK, HTTP and CLI**

*Our team wiki needs one short table. Some of us use the Anthropic SDK, one service talks plain HTTP, and ops lives in the `ant` command-line tool. How does each opt in when listing a Claude Managed Agents session's files?*

All three send the same beta value, `managed-agents-2026-04-01`, which is required whenever a Files API listing is filtered by `scope_id`. What changes is the way you supply it:

| Interface | What to add |
|---|---|
| SDK, on `client.beta.files.list({scope_id: session.id})` | `betas: ["managed-agents-2026-04-01"]` |
| Raw HTTP | `anthropic-beta: managed-agents-2026-04-01` |
| `ant beta:files list --scope-id` | `--beta managed-agents-2026-04-01` |

SDK users should not skip the first row. Managed Agents is in beta, and although the SDK sets this header on session calls, `client.beta.files` does not add it.